**Q: What should a history summary for a computer use agent contain?**

Anthropic's example summarization prompt, `COMPACT_PROMPT`, appears in "Best practices for computer and browser use with Claude" (May 13, 2026). It opens by asking for "a detailed summary of this conversation that will REPLACE the conversation history." The summary has to capture everything the agent needs to continue without re-reading the original conversation. The prompt requires eight sections:

1. User Instructions
2. Task Template (if the workflow is repeatable)
3. Constraints and Rules
4. Actions Taken
5. Errors and Fixes
6. Progress Tracking
7. Current State
8. Next Step